Section 4 of the claude-tag-plugins Individual Contributor License Agreement v2.2, headed Legal Entitlement, has the Contributor represent that they are legally entitled to grant the agreement's license. If an employer has rights to intellectual property the Contributor creates that includes the Contributions, the Contributor represents one of three things: they have received permission to make Contributions on that employer's behalf, the employer has waived such rights for the Contributions, or the employer has executed a separate Corporate CLA with Anthropic.